A forum-moderation company likes how its live calls to Claude Fable 5.2 hand declined requests to a second model. It now plans to reuse the same request body for an overnight bulk job and for a deployment through a cloud provider. The handover comes from refusal fallbacks, a beta feature set with the `fallbacks` parameter on a Claude Messages API request, and it does not travel everywhere. The Batches API rejects the parameter, so `fallbacks` has to be stripped from batch requests. Amazon Bedrock, Vertex AI and Microsoft Foundry do not offer it, and Anthropic's docs don't list it for Claude Platform on AWS. Work that depends on the automatic handover belongs on direct calls to `https://api.anthropic.com/v1/messages`, with the header `anthropic-beta: server-side-fallback-2026-07-01` and a field such as `"fallbacks": [{"model": "claude-opus-4-8"}]`.